Visitors to a payroll vendor's website type into an open chat box, and a Java service has to hand the sales team a tidy lead. So far it splits Claude's prose on colons, which breaks whenever the wording shifts.

JSON outputs, a structured outputs feature of the Claude API, hold the reply to a schema. The Java SDK derives that schema from a class passed to `outputConfig()`, and the builder then produces a `StructuredMessageCreateParams<T>`:

```java
static class ContactInfo {
    public String name;
    public String email;
    public String plan_interest;
    public boolean demo_requested;
}

void main() throws Exception {
    AnthropicClient client = AnthropicOkHttpClient.fromEnv();

    StructuredMessageCreateParams<ContactInfo> params = MessageCreateParams.builder()
        .model(Model.CLAUDE_OPUS_5_6)
        .maxTokens(1024)
        .addUserMessage("Extract the lead: John Smith (john@example.com) wants an Enterprise demo.")
        .outputConfig(ContactInfo.class)
        .build();

    StructuredMessage<ContactInfo> response = client.messages().create(params);
}
```

`ContactInfo` should be declared as a top-level class or a `static` nested class. The parsed object is read from the response's content blocks.